**Q: What's Modal, and why would I run Claude Managed Agents tools on it?**

Modal is a cloud platform built for AI workloads and one of the supported providers for self-hosted sandboxes, where a Claude Managed Agent executes its tools in an environment you configure. Its sandboxes share the same foundation as Modal's functions, storage and networking primitives. Anthropic's May 19, 2026 announcement, which launched self-hosted sandboxes in public beta, makes three claims about Modal's custom container runtime: it delivers sub-second startup on any image, it scales to hundreds of thousands of concurrent sandboxes, and it provides CPU and GPU resources on demand.